**Q: We moved a connector to "Always ask" on a custom role (Claude Enterprise), and now a scheduled task sometimes stalls or finishes without using it. Related?**

Yes, that is expected. "Always ask" keeps every tool available, but members must confirm each call, and "Always allow" is removed from their personal approval menu for those tools. Scheduled tasks in the cloud may therefore wait for approval or finish without the tools set to Always ask. Scheduled tasks on a member's computer do the same once Claude Desktop is up to date, with Claude Code routines as the exception. If the task needs a tool without confirmation, review that tool's level on the role's Connectors tab and the organization-wide tool policy, since the stricter of the two applies.